**I was planning to append every Sign in with Claude refresh token to a history table keyed by email. Any objection?**

Yes, two. Store the token with the user's `sub` rather than the email address, and keep only the newest one.

When your authorization request includes the `offline_access` scope (with **Offline access** turned on in the app's **Permissions** tab), the response to the code exchange in Step 3 gains a `refresh_token`. Hold on to it through ID token validation. In Step 5, where you create or link the account, save it alongside that user's `sub`. If a refresh token is already saved there from an earlier sign-in, the new one takes its place. Sign in with Claude is in beta, so this behavior can change.